**Which file names a Git-synchronized plugin in Claude Enterprise?**

For a plugin synchronized from Git, the name that the Plugins API returns is set by the plugin's entry in the file that lists the marketplace's plugins, `marketplace.json`. The same entry is also able to supply `displayName`, `description`, and `version`, the other values a manifest declares. What you read can therefore differ from `plugin.json`. On the plugin object, those three values arrive as `display_name`, `description`, and `manifest_version`, each reading `null` where nothing was declared, alongside `name`.